**Q: Autocomplete only returns hints, so I take it there's nothing to secure in MCP completion?**

There are four mandatory security requirements. Under the Model Context Protocol (MCP) 2026-07-28 specification, implementations of completion (argument suggestions served through `completion/complete`) MUST validate all completion inputs and MUST implement appropriate rate limiting. They MUST also control access to sensitive suggestions and prevent completion-based information disclosure. The last two address your assumption directly, because the suggested values themselves can be sensitive. All four are stated at the MUST level, so none of them is optional.